A rule meant to flag logging calls will also trigger on "login", "dialog" and "catalog" if its pattern is only `log`, because each of those words contains the same letters. Narrowing the regex to the actual call forms fixes this:

```yaml
pattern: console\.log\(|logger\.
```

The `|` means OR, and the backslashes make the dots and the parenthesis literal. This mistake is the "too broad" pitfall described for hookify rules by the writing-hookify-rules skill, part of the hookify plugin in anthropics/claude-plugins-official.